Alongside attendee activities, the Common Room plugin's call-prep skill proposes two more kinds of update after a call. One is a single note on the organization holding the summary, objections, and next steps with owners and dates. The other is role tags such as "Champion". Claude looks up existing tags with `commonroom_list_objects` (objectType `Tag`) and reuses them, creates a missing one with `commonroom_create_object` (objectType `Tag`, entityType `contact`), and applies tags with `commonroom_update_object`.